Existing code to learn from is an assumption built into the `/feature-dev` workflow, so a project needs a codebase already in place before the command is used. Code review adds a second need, a Git repository, and an installed copy of Claude Code is the third. Together these are the stated requirements of feature-dev, Anthropic's Feature Development Plugin.